Claude Platform on AWS does not offer Claude Mythos 5.1, and the docs don't list Claude Mythos 5.2 for it either. Claude Mythos 5.2 (`claude-mythos-5-2`), which is limited to verified organizations, is available on the Claude API and on Claude Models on Google Cloud (Anthropic managed). Any other platform should be confirmed on the model's docs page.